# Porting notes: moving a Java tool loop to the Claude API beta endpoint

A tool loop written with the Anthropic Java SDK often starts on `client.messages()`. Task budgets, context editing and the MCP connector are beta features, so adopting any of them means calling `client.beta().messages()` instead.

**Imports.** Non-beta types come from `com.anthropic.models.messages` and beta types from `com.anthropic.models.beta.messages`. Each package has its own `MessageCreateParams`, and the import must match the client path. The beta features use `Beta`-prefixed types, among them `BetaOutputConfig`, `BetaContextManagementConfig` and `BetaMcpToolset`.

**Reading arguments before the port.** A tool-use block carries the arguments of a tool call. The non-beta `ToolUseBlock` and `ServerToolUseBlock` lack an `.input()` method, so the old code converts the raw value:

```java
record MyInput(String city) {}

MyInput args = toolUse._input().convert(MyInput.class);
```

That conversion needs `MyInput` to be a record or to have `@JsonProperty` on its fields. Passing `Map.class` instead gives an untyped map.

**Reading arguments after the port.** `BetaToolUseBlock` has a typed accessor, which shortens the line:

```java
MyInput args = betaToolUse.input(MyInput.class);
```

**Adding a task budget.** The budget sits one level down, inside the output config. The dots stand for the remaining builder calls:

```java
.outputConfig(BetaOutputConfig.builder().taskBudget(BetaTokenTaskBudget.builder()...))
```

**Adding an MCP server.** The MCP connector links Claude to an MCP server through a pair of calls on the request builder. One declares the server, and the other adds a toolset that refers to the server by name:

```java
.addMcpServer(...)
.addTool(BetaMcpToolset.builder().mcpServerName(...).build())
```